Opportunity evidence from Search Console, business relevance, effort and measurable acceptance criteria are the four inputs that one skill uses to build an editorial investment queue. That is how the Claude marketplace listing for Search Console Skills, the plugin by Automations.app, describes it. The listing identifies the skill by the name `sc-content-investment-brief`.